The latest `@opentelemetry/exporter-trace-otlp-http` works with Anthropic TypeScript SDK tracing once `@opentelemetry/sdk-trace-node` is replaced, because exporter versions from 0.300.0 need a newer `@opentelemetry/api` than that package allows. Four packages take its place. After installing them, set up and register a tracer provider (the object that creates spans and passes them to the exporter) before the first call that you want to trace.

```bash
npm install @opentelemetry/api @opentelemetry/sdk-trace @opentelemetry/context-async-hooks @opentelemetry/core
```